**Three audiences, three interfaces: a comparison**

In question 8 of its founder interview, Anthropic's launch-your-agent skill asks who will use the new Claude Managed Agent and where they will interact with it. The answer determines what serves as the interface.

| Audience | Interface |
|---|---|
| The founder alone, content with a terminal | The launch scripts plus `ant` or curl are the interface, and nothing more is built. |
| The founder and a small team who want visibility | They use the Console (session list and session viewer) and the generated agent-overview page. |
| Customers inside the founder's product | The founder's app calls the Claude Managed Agents API and supplies its own UI. |

For the team case, the skill also offers a generated interface where it suits the need. Claude Code builds it in a follow-up session, and it is planned for v1, the version after the first launch (v0).

The two team surfaces do different jobs. The file `agent-overview.html`, accompanied by `overview.css`, is a static spec sheet of every primitive in use. Claude Code writes it once after the interview and afterwards edits only the slots that change: the status pill, IDs, run-log rows and verdicts. The founder does not run it as a script, and live observability remains in the Console.

The customer case asks the most of the founder's code. The app opens a session per user (or per job), keeps a vault per end user (`metadata.external_user_id`) and relies on webhooks for completion. Its UI streams events, shows outputs and surfaces `always_ask` confirmations. That last duty matters because `always_ask`, the permission policy that makes an agent ask before running commands or posting, needs an interface that displays the confirmations. The policy is set on `bash` or on the relevant `mcp_toolset`, and MCP tools default to asking already.